One wording of the comparison point runs through the whole client review prep document: whenever a figure carries a reference, in the Executive Summary or elsewhere, it repeats the reference exactly as it was first declared. Four declarations are possible. They are "IPS dated [date]" (IPS meaning investment policy statement), "assigned model [name], as of [date]", "stated tolerance captured by [the meeting-intelligence tool]", and "no stated reference on file". The declaration is made on the Reference line of the Data Note, part of the `/pre-meeting` template in Anthropic's Claude for Financial Advisors plugin.